One more round of prompt edits is always tempting after a cleanup brings no saving. To prevent that loop when reducing the cost of a Claude-powered app, name a cost bar before the cleanup round runs and commit to declaring the prompt exhausted as a cost lever if the cleaned version does not get under it. A miss then goes on record as a finding. This advance commitment is known as pre-registering the falsifier.